`policy_mode: layered` makes the Claude apps gateway merge each matching policy onto the ones listed below it in `policies`, but not every key accumulates. Allow-lists such as `availableModels`, single values, and blocks such as `sandbox` are each taken whole from the first-listed matching policy that sets them. When two groups both define `availableModels`, a member of both receives the higher policy's list alone. This mode is available with Claude Code v2.1.316 or later on every gateway replica.